A physician writing his first study plan sees how polished the generated text looks and wonders whether it is close to ready for enrolling patients.

The example metadata in Step 3 of Anthropic's clinical-trial-protocol skill, in the anthropics/healthcare repository, says otherwise. The `notes` array in `waypoints/02_protocol_metadata.json` marks the document as a planning draft and lists what is still outstanding, including these entries:

```json
"DRAFT for planning purposes",
"Requires biostatistician review",
"Requires IRB approval",
"Requires FDA feedback",
"Sponsor TBD items require completion"
```

The protocol therefore still needs a biostatistician's review, approval from the IRB (institutional review board), feedback from the FDA, and the sponsor's to-be-determined items filled in. This matches the skill's disclaimer that its protocols are preliminary and do not constitute official FDA or IRB determination or approval.